A computer science student, Dele, is drawing a system diagram for a seminar on AI agents. He wants to know where web pages actually load when an agent browses, and how much freedom the agent has over them.

For Claude Duet, Anthropic's agent that uses a computer to do work for a person, the browser runs in its own dedicated virtual machine in the cloud. That machine is separate from the model. It is also separate from the cloud computers the agent works on, so Dele's diagram needs a distinct box for it.

The agent drives the browser only through a fixed set of commands, which Anthropic illustrates as "open this page, click here, type this." Whatever a site runs stays on the browser machine.